For consumer companies, a peer comparison puts weight on inventory turns, gross margins and revenue growth, and brings in brand value, same-store sales and customer acquisition cost as added metrics. Industrial companies call for a different set: geographic mix, order book trends and backlog are added, while cyclical adjustments, asset turnover and return on invested capital (ROIC) are emphasized. Both adjustments come from comps-analysis, Anthropic's comparable company analysis skill in the financial-services repository's market-researcher plugin.